During code review at a wholesale bakery, a colleague notices that the developer of the order-intake agent pasted the proxy's secret key straight into the server's YAML settings. The proxy uses one key that never expires.

On a self-hosted Claude Managed Agents server, credentials never go in the settings file. With `inference.provider: gateway`, a single long-lived key is handled by `inference.credentials.supplier: env`. That supplier requires `inference.credentials.env.var` (`CMA_INFERENCE__CREDENTIALS__ENV__VAR`), whose value is the name of an environment variable. The key itself lives in that variable, in the server's environment.

```yaml
inference:
  provider: gateway
  credentials:
    supplier: env
    env:
      var: BAKERY_PROXY_KEY
```

The developer removes the secret from the file, puts it in `BAKERY_PROXY_KEY` in the server's environment, and leaves only that name in the YAML. `env.var` has no default, so it must be set whenever the supplier is `env`.